The document collection in the MCP chatbot project of the Claude Academy course "Claude with Google Cloud's Vertex AI" is stored entirely in memory, a choice made for simplicity. It includes files like `document.pdf`, `spreadsheet.xlsx`, `report.txt` and `spec.md`. The project's MCP server, the component that provides tools to Claude, has one tool for reading these documents and another for updating them, and users reach them through natural language at the command line.